**Forked skills in Claude Code dynamic workflows**

A forked skill is a Claude Code skill with `context: fork`, which runs in its own subagent. When an agent in a dynamic workflow invokes one, that agent waits for the result and receives it, even when the skill doesn't set `background: false`. Before v2.1.295, the agent didn't wait when the skill ran in the background, and the result arrived in the main conversation instead of reaching the agent.